Support staff at a pet-food subscription company can't look up orders through Claude. The developer tries to run a connection check inside the container, only to discover that the container isn't up.

For an MCP tunnel in Claude Enterprise, `doctor` is the usual diagnostic for a tunnel client that never connects, but a tunnel client that isn't running calls for a different step.

On Docker Compose, the developer reads the container's output from the install's deployment directory and looks the error up among the tunnel client errors:

```bash
docker compose logs tunnel-client
```

On Helm, the deciding detail is the pod's status. A pod that isn't Ready but shows `Running` is the right target for `doctor`. Any other status, such as `Pending`, `Init:0/1` or `CrashLoopBackOff`, is handled as a rollout that doesn't finish. That needs prompt attention, because old pods serve only until they restart.